A mobile developer has three local commits he hasn't pushed. After updating Claude Code, he starts a new git worktree and finds those commits missing from it, although the same step kept them on his previous version.

The cause is a change in Claude Code 2.1.133, which added the `worktree.baseRef` setting. It chooses where `--worktree`, `EnterWorktree` and agent-isolation worktrees branch from, and it takes two values. With `fresh`, they branch from `origin/<default>`. With `head`, they branch from local `HEAD`. The default is `fresh`, and that default changed `EnterWorktree`'s base back to `origin/<default>`. It had been local `HEAD` since 2.1.128, which is the behavior he remembers.

To keep unpushed commits in new worktrees, he sets:

```
worktree.baseRef: "head"
```